**`json` and `AnyUrl` in a Python MCP client**

`json` and `AnyUrl` are the two imports added for the `read_resource` function of a Python client for the Model Context Protocol (MCP). That function reads resources, the data an MCP server exposes for use in prompts.

```python
import json
from pydantic import AnyUrl
```

`json` parses resources whose content is JSON, through `json.loads(resource.text)`. `AnyUrl`, which comes from `pydantic`, wraps the resource's URI string as `AnyUrl(uri)` before it is passed to the MCP session.